**A trust question when adding a folder to Claude Code**

You add a folder to an interactive terminal session, and Claude Code first asks whether you trust it. On v2.1.326 or later, this question appears when the folder falls outside what you have already trusted, which Claude Code calls workspace trust. Both routes trigger it: launching with `claude --add-dir` and running `/add-dir` once the session is underway.